Exporting Claude data gives users a copy of their chats, and it can be done at any time. That includes chats made with Claude Haiku 4.5, the model that Anthropic removed from the model selector on the Free, Pro, and Max plans on October 29, 2026. Those chats were not deleted and are still in the account.